"Suggestion accept rate" is a usage metric in the Claude Code analytics dashboard for Claude for Teams and Claude for Enterprise. It is the percentage of permission decisions for the Edit, Write and NotebookEdit tools that were approvals. The calculation includes approvals made by a permission mode, a rule or a hook, so it is not limited to approvals that a developer gave by hand.